Windsor.ai for Paid Media, the plugin that Windsor.ai made for managing ad campaigns from Claude, carries the Verified developer tier in the Claude marketplace. A Verified plugin comes from a developer whose identity Anthropic has verified. The marketplace files this plugin under two categories, Marketing and APIs.